A nonprofit's communications officer leaves a kickoff call for a new website with rambling notes and a half-defined scope. Her team expects a schedule in the morning. Anthropic's Claude Cowork product guide shows Claude Cowork turning such notes into a project plan with this prompt:

```
Read ~/Projects/website-redesign/kickoff-notes.md. Turn it into a project plan with milestones, task breakdown under each milestone, owners (use the names mentioned in the notes), a rough timeline assuming a six-week delivery, and a risks section. Output as both a markdown doc and a CSV.
```

Two files come back: a readable markdown plan for people and a structured CSV for a tracker. The guide says Claude Cowork will flag anywhere the kickoff notes were ambiguous rather than inventing details, so the parts of the scope that the call left unclear are pointed out to her.